An internal chargeback tool at a consulting firm bills each team for how much its people have spent on Claude this month. It crashed once when converting a figure to an integer, and another time it showed a heavy user at zero.

Both symptoms match `period_to_date_spend` in the Spend Limits API, which is offered to Claude Enterprise organizations only. The field holds a member's spend accrued since the start of the current `period`, the recurring window (`monthly`) over which spend resets. It is a string in minor currency units, cents for USD, and it might carry a fractional part such as `"41280.125"`, so it needs decimal parsing. It might also read `"0"` when the spend reading is temporarily unavailable.

The value is informational, not transactional, so the developer stops posting charges from it. Usage and cost reporting belongs to the Analytics APIs or the Usage and Cost Analytics API.